A school administrator, Walter, wants one place in Claude Cowork for everything about the new tutoring program rollout. He hesitates because the files may move to a different folder next month, and he worries about locking in the wrong setup.

The place he wants is a project, a workspace tied to a specific stream of work. To create it, Walter clicks **Projects** in the sidebar, then **New project**, and chooses a starting option: from scratch, from an existing folder on his computer, or from an existing project built up in conversations with Claude. He can pick whichever makes the setup easiest today, because the project's working folder, instructions and connectors can be changed at any time. When the files move next month, he changes the working folder of the same project.